Noor manages a shared research codebase and wants her lab's dashboard pinged each time someone begins working in Claude Code. The dashboard has a web endpoint, so she intended to have Claude Code post to it directly at startup.

Hooks are handlers that Claude Code runs automatically at lifecycle events, and the event that fires when a session begins is `SessionStart`. It supports only `command` and `mcp_tool` hooks, which rules out the `http` type she had in mind, along with `prompt` and `agent`. The `Setup` event is narrower still and supports only `command` hooks.

Noor has two routes on `SessionStart`: a `command` hook whose shell script contacts the dashboard, or an `mcp_tool` hook that calls a tool on an MCP server. If she later moves the job to `Setup`, the shell command is the only version that carries over.